**"Show me the code" and "explain your analytical approach"**

"Show me the code" and "explain your analytical approach" are two requests that prompt Claude to reveal its computational methods during genomic data analysis. A researcher uses them to verify that Claude is applying statistical methods appropriate to the data type. The check builds confidence in the results, and it also helps the researcher explain the analysis to reviewers.